A file that a member cannot open in Microsoft 365 stays out of Claude's reach too, even after `Files.Read.All` has been granted to the Entra application behind the Microsoft 365 connector in Claude for Government. That permission is delegated, meaning it acts on one member's behalf and is limited to that member's own access. Since every member signs in to the connector in Claude Desktop separately, the existing sharing rules, Microsoft 365 permissions, and Conditional Access policies remain in force as they are.